**Q: My agent built on Claude forgets everything between sessions. Is there something on the Claude marketplace for that, and what is it called?**

Mem0 is the listing to look at. It appears on the Claude marketplace at claude.com/marketplace/plugins/mem0 under the tagline "Persistent memory for AI agents & assistants". According to the listing, connecting Mem0 to Claude gives your agent persistent memory across sessions, meaning that information saved in one session remains available in later ones. The page has an "Add to Claude" button for making the connection. Once Mem0 is connected, Claude can keep user preferences, project context and conversation history as stored memories.